Wanting shorter replies from a customer support chatbot, a developer lowered `max_tokens` to 2,000 and left the reasoning allowance at 2,000 as well. The Claude API began answering with a 400 `invalid_request_error` whose message starts:

```text
`max_tokens` must be greater than `thinking.budget_tokens`.
```

The allowance is `budget_tokens`, the fixed thinking budget used by extended thinking. This error occurs when the budget is equal to or larger than `max_tokens` and interleaving, which is thinking after tool results, isn't in effect. Two equal values fail, because `max_tokens` has to be strictly greater.

Either side can move. The developer can raise `max_tokens` above 2,000, or lower `budget_tokens` below it, for example to 1,500. A lowered budget still has to be at least 1,024, the minimum for extended thinking.